A comprehensive research summary, formatted as a .md artifact, is what a user receives when they want evidence about a device or drug rather than a full protocol. To produce it, the workflow first gathers the device or drug details in Step 0 (Initialize Intervention), and then looks for similar trials, FDA guidance and published protocols in Step 1 (Research Similar Protocols). Running just those two steps is Research Only Mode of the clinical-trial-protocol-skill in Anthropic's Life Sciences Marketplace for Claude Code.